A Windows developer denies the Bash tool in his Claude Code settings, assuming that Claude will use PowerShell for commands. In his setup Claude then cannot run any commands at all, and he does not know why.

On Windows, denying the Bash tool can also turn off the PowerShell tool, which leaves Claude with no shell tool. Claude Code 2.1.287 added a startup warning for this situation, so he learns about it as the session begins and can reconsider the deny rule.

The release brought a second Windows change that matters if he allows Bash again. It improved the speed of the Bash tool by removing a subshell that ran before every command.